A consultant leaves the instructions blank on his first try and is surprised that his character still comes back with gems. He asks what is left to compete over. The README for Agent Battle, Anthropic's Minecraft workshop on Claude Managed Agents, expects this. The bot starts at y=-40 with an iron pickaxe and spare materials, and the README says Claude gets diamonds even with an empty `system` prompt because it knows Minecraft.

The contest is efficiency: more diamonds per token in a 5-minute run. The README names three faults of the default agent. It chats too much, it polls state redundantly, and it does not relocate after veins. A tuned `system` prompt, written in the `AGENT = dict(...)` block of `my_agent.py`, fixes those.